**`view` in `anthropic_beta_bedrock_memories`**

`view` is an optional string argument of the Anthropic Terraform provider's `anthropic_beta_bedrock_memories` data source, which lists memories from a memory store. It accepts `basic` or `full` and decides whether each memory in the response includes its `content`. The default, `basic`, sets `content` to `null`. With `full`, the content is included and a page holds at most 20 items.

```hcl
data "anthropic_beta_bedrock_memories" "example" {
  memory_store_id = "memstore_..."
  view            = "full"
}
```